An alert in a crossword-hint app fires whenever a Claude API call misses prioritized handling, but it lumps together two causes: calls that never qualified and calls that qualified when the reserved allowance was used up. The developer wants separate alerts.

Two signals on a Messages API response tell them apart. The `usage.service_tier` field shows the tier actually assigned, such as `"priority"`. The `anthropic-priority-*` headers, for example `anthropic-priority-input-tokens-remaining`, show eligibility: their presence means the request was eligible for Priority Tier, even if it was over the limit. They are returned for `service_tier="auto"` requests to a model with a Priority Tier commitment.

A response that carries the headers without being assigned `"priority"` came from an eligible request that did not get the tier. Priority Tier, which places requests ahead of all others, covers existing commitments only, and service tiers are legacy.